A developer for a chain of garden centers keeps product sheets in an S3 folder and has been pasting their contents into prompts. Claude Managed Agents on Amazon Bedrock can mount the folder into the session's sandbox instead. In the beta Create Session request (`POST /anthropic/v1/sessions`), he adds an `s3_mount` entry to `resources` with `type`, `mount_as`, `mount_path`, `region` (the bucket's AWS Region, such as `us-east-1`) and `s3_uri`. The fields `description`, `instructions` and `is_output` are optional. `mount_as` accepts `"read_write"` or `"read_only"` and is required, so no folder starts writable unless he asks for that. The account needs S3 folders and files turned on, the agent needs the `read` tool, and the sandbox must be an AgentCore Runtime on platform version V2 whose image can mount S3 folders.

```json
"resources": [{
  "type": "s3_mount",
  "mount_as": "read_only",
  "mount_path": "/mnt/product-sheets",
  "region": "us-east-1",
  "s3_uri": "s3://garden-catalog/sheets/"
}]
```